Diagnosis, in Doppel's self-healing phishing detection system, is the step of working out why a detection failed. Anthropic's case study on Doppel says it carries the highest accuracy bar, because a wrong call costs the most there: whatever the model decides gets distilled into the rest of the pipeline. The model has to read the miss along with the classifier's reasoning and then derive the general principle behind it, instead of writing a rule around that one email.